**Turning on thinking broke a request that asked for short output**

An application calls Opus 4.6 through the Claude API with an output limit of 1000 tokens. After a developer adds extended thinking with a budget of 10000 tokens, the call fails. The two numbers are in the wrong order: on Opus 4.6 and earlier models, the thinking budget has to sit below the output limit. Raising the limit to 16000 makes the pair valid:

```
thinking: budget_tokens=10000, max_tokens=16000
```

Written as a rule, `budget_tokens` < `max_tokens`. A budget that equals or exceeds `max_tokens` breaks it.